Raw video, share and audio data in the Zoom Video SDK for Linux each have their own memory-mode setting: `videoRawDataMemoryMode`, `shareRawDataMemoryMode` and `audioRawDataMemoryMode`, all fields of `ZoomVideoSDKInitParams`. The architecture guide in the Zoom plugin from anthropics/knowledge-work-plugins gives one instruction for them: "Always use heap mode for raw data". All three therefore take the same value, `ZoomVideoSDKRawDataMemoryModeHeap`.

```cpp
ZoomVideoSDKInitParams init_params;
init_params.audioRawDataMemoryMode = ZoomVideoSDKRawDataMemoryModeHeap;
```